**Q: I'm new to IAM and setting up roles for Claude Platform on AWS. I see a permission for processing environment work. Should all our roles get it, and does a ready-made policy include it?**

That permission is `aws-external-anthropic:ProcessEnvironmentWork`, and it should go only to principals (the IAM identities making requests) that run self-hosted environment workers. It allows a self-hosted sandbox worker to poll for work items, acknowledge them, heartbeat, stop them, and post results. A role that runs no worker should not hold it.

For the worker role itself, the managed policy `AnthropicSelfHostedEnvironmentAccess` includes `ProcessEnvironmentWork`. The same policy also explicitly grants `GetSession`, which reads session metadata, events, resources and threads. A role that only looks at work items can use `GetEnvironment`, which authorizes `GET /v1/environments/{id}/work`.